An engineer newly assigned to a customer-support bot types a request to have its tests reviewed, without saying where in the large repository those tests live. Under Anthropic's eval-audit-and-sweep skill (from anthropics/cwc-workshops), Claude's first step is to locate the eval. The skill names three things to find: the golden set, the judge or scoring function, and the entrypoint that runs one full pass of the eval. It also covers the engineer's omission directly. If the user has not pointed at a specific directory, Claude is told to ask. So the engineer can expect a question about which directory holds the eval, and naming that directory in the original request would make the question unnecessary.